# Editing exercise: correcting an internal wiki about Claude model retirements

A team wiki summarizes Anthropic's model deprecations (notices that a model is no longer recommended) and retirements (when requests to it start failing) on Anthropic-operated platforms. Each quoted line contains an error. Find it before reading the correction.

**Line 1.** "Claude Haiku 3 was retired before Claude Haiku 3.5."

The order is reversed. `claude-3-5-haiku-20241022` (Haiku 3.5) was retired on February 19, 2026, after a December 19, 2025 deprecation. `claude-3-haiku-20240307` (Haiku 3) was only deprecated on February 19, 2026, and its retirement followed on April 20, 2026. The recommended replacement for either is `claude-haiku-4-5-20251001`.

**Line 2.** "Claude Sonnet 3.5 and Claude Sonnet 3.7 were retired together on October 28, 2025."

That day retired only the Sonnet 3.5 pair, `claude-3-5-sonnet-20240620` and `claude-3-5-sonnet-20241022`, deprecated since August 13, 2025. For `claude-3-7-sonnet-20250219` it was the deprecation date, with retirement on February 19, 2026. All three map to `claude-sonnet-5-5`.

**Line 3.** "Replace Claude 2 and Claude 2.1 with a Sonnet model."

The recommendation for `claude-2.0` and `claude-2.1` is `claude-opus-4-8`. They were deprecated on January 21, 2025 and retired on July 21, 2025.

**Line 4.** "Claude Opus 4.5 runs until February 22, 2027 for everyone on Microsoft Foundry."

The November 23, 2026 notice granted that date only to Azure subscriptions that sent requests to the model before January 22, 2027. Other subscriptions kept January 22, 2027, the date also set for the Claude API, Claude Platform on AWS and Claude Models on Google Cloud (Anthropic managed).